Someone on a Free, Pro, Max or Ultra plan who no longer wants to confirm each calendar invitation response can switch off the prompt for that one tool. Until they do, Claude's default outside "Automatically approve" mode is to ask before using the Microsoft 365 connector's confirmation-required email, calendar, automatic-reply and Teams tools. After the change, Claude goes ahead with that tool and doesn't ask. The per-tool option that the user picks is Always allow.